A published Skills extension based on Resources was the outcome that the Skills Over MCP Working Group set as its measure of success for specification work in the Model Context Protocol (MCP). The group, which defines how agent skills are discovered, distributed and consumed through MCP, records that goal as achieved. The proposal that fulfilled it is Final SEP-2640.